A team listing the beta dependencies of its Claude Enterprise MCP tunnel, the link between claude.ai and private Model Context Protocol (MCP) servers, should look at where the certificates come from. Supplying your own certificates keeps the stack's setup component off the beta interface. Otherwise `setup`, which generates the proxy's certificate and its signing certificate authority, relies on it. The interface in question is called the tunnel certificate API, and it is in beta.